**Why an old card might still be charged for Claude**

A declined default card can, on some accounts, lead to a charge on another card saved for a web-purchased Claude Pro, Max, or Ultra plan. That other card may be the one the subscriber replaced, since swapping cards leaves the old one stored. To keep a card from being used, remove it; a replaced card can usually still be found in the payment method list under Settings > Billing.